**One setting, four typed languages: switching off `web_fetch`**

Suppose several services in different languages all create Claude Managed Agents and should share one tool setup: every built-in tool except the web pair, with the `auto` permission policy, under which the server evaluates each call. In JSON the target reads:

```json
{"tools": [{"type": "agent_toolset_20260401",
  "default_config": {"enabled": true, "permission_policy": {"type": "auto"}},
  "configs": [{"name": "web_fetch", "enabled": false}, {"name": "web_search", "enabled": false}]}]}
```

The typed SDKs treat each `configs` item as one member of a union keyed on `type`. There are eight members for the eight tools, so the first item above is a `BetaManagedAgentsWebFetchToolConfigParams` and the second a `BetaManagedAgentsWebSearchToolConfigParams`. The `web_fetch` item is built as follows, with `...` standing for the settings.

C# uses an object initializer:

```csharp
new BetaManagedAgentsWebFetchToolConfigParams { Enabled = false }
```

PHP uses a static `with` call and a named argument:

```php
BetaManagedAgentsWebFetchToolConfigParams::with(enabled: false)
```

Java passes a builder's result to `addConfig`:

```java
.addConfig(BetaManagedAgentsWebFetchToolConfigParams.builder()...build())
```

Go places a pointer in the matching arm of a union struct:

```go
BetaManagedAgentsAgentToolConfigParamsUnion{OfWebFetch: &anthropic.BetaManagedAgentsWebFetchToolConfigParams{...}}
```

For the second item Go uses `OfWebSearch`; the six arms left over are `OfBash`, `OfRead`, `OfWrite`, `OfEdit`, `OfGlob` and `OfGrep`. Each service needs both web items and the `default_config` to match the JSON target.